A field agronomist working with rubber growers has redrawn a farm's outline after walking its edges. She wants to enter the new outline into the tool her team uses for forest-loss checks, and she wonders where the map shapes go and whether the old outline stays.

Her team uses EUDR compliance, a Claude marketplace plugin for the EU Deforestation Regulation. Its listing answers both questions. The plot and farm tools send plot geometry, meaning the shape of each plot, to emem.dev for measurement, so running them passes that geometry to that service. Setting a farm boundary replaces the old one rather than adding a second outline beside it. If she wants the earlier boundary for comparison, she should keep a copy of it before she sets the new one.